Anthropic's CFO and board need a narrative covering revenue performance, margins, cash deployment and the implications for the remainder of the year. The knowledge behind it comes from finance teams that work directly with parts of the business, such as go-to-market finance working with sales, and pass what they learn back to a central group. That group is corporate finance. Alice Fong, a member of Anthropic's corporate finance and strategy team since March 2025, places it at the center of the finance organization.